**One definition of a head across three teams**

Headcount meetings at a biotech startup stall on definitions. HR counts people one way, the planning team counts another, and Accounting brings a third spreadsheet. The head of finance has tried circulating a memo of rules, but each team interprets it differently.

She has already built a custom skill in Claude Cowork called `/headcount-recon`, a saved version of her headcount reconciliation task. The skill carries the team's cost-center map, its break categories (the types of difference among roster, plan, and payroll), and its loaded-cost assumptions. Sharing the skill with her teammates puts those same rules in their hands, so HR, FP&A (financial planning and analysis), and Accounting all reconcile from the same definition of a head.